Every morning, a recurring job tidied Chloe's test reports. Since she switched computers, it has vanished from her task list.

The job was a Code scheduled task in Claude Desktop on third-party (3P). Such a task needs its folder copied to the new device and trusted there before an import. Chloe copies the folder, trusts it, and imports the export file again. If the task is still missing after that, she creates it again.

One exception applies on Windows: a Code scheduled task whose folder is on a mapped network drive doesn't move with an export and import. In that case Chloe either creates the task again or asks her administrator to copy her data, meaning her application-data directory and related folders, to the same paths on the new device.